Ingrid is building a Claude Code plugin for her design-system team. After she edited the file that defines its automatic actions, none of them ran. Those actions are hooks, which run on events in a Claude Code session, and hers are no longer loading.

Claude Code reports this kind of failure in the **Errors** tab of the `/plugin` panel and in the output of this shell command:

```shell
claude plugin list
```

The message takes a form such as `Couldn't load hooks from <path>`, `Failed to load hooks from <path>`, or `Hook load failed`. It names the problem, and the remedy is to fix what it names. Examples are invalid JSON and a missing top-level `hooks` key, so Ingrid reads the message and corrects the file accordingly. Before she publishes the plugin, `claude plugin validate <plugin-directory>` can catch a JSON syntax problem in `hooks/hooks.json`.